**Setting a plugin to `required` for the whole organization in Python**

When a plugin in a Claude Enterprise organization is ready to move beyond a pilot group, its organization-wide installation value can be set, for example to `required`. With the Python SDK for the Plugins API, you pass the plugin's ID, the preference, and the string `"organization"` as the target. You can read `plugin_id` and `installation_preference` from the result. The method is `installation_settings.update`:

```python
client = anthropic.Anthropic()

setting = client.organization.plugins.installation_settings.update(
    "organization",
    plugin_id="plugin_01Hq3vX8kZcN2mB7pR4tY9wL",
    installation_preference="required",
)
print(setting.plugin_id, setting.installation_preference)
```